Two teammates disagree about their contract-drafting agent. Lena wants to discard Claude's earlier reasoning to shrink the context, while Tom wants to keep it so that more requests hit the cache.

Both choices are settings of `keep` in the Claude API context editing strategy `clear_thinking_20251015`, which manages extended thinking blocks. Lena's entry for the `edits` list retains only the last turn's thinking:

```python
{"type": "clear_thinking_20251015",
 "keep": {"type": "thinking_turns", "value": 1}}
```

Tom's entry preserves all thinking blocks for maximum cache hits:

```python
{"type": "clear_thinking_20251015", "keep": "all"}
```

Neither needs a token threshold. A trigger is optional for this strategy, because clearing is based on the `keep` value. The May 22, 2025 Claude Cookbook tutorial, written in Python for Claude Sonnet 4.6, described context management as beta, with the `context-management-2025-06-27` flag required and thinking enabled in the call.